**How to customize the claude-tag-oncall plugin**

claude-tag-oncall gives @Claude oncall skills in Slack, and each skill comes with built-in defaults for process and report format. Teams can shape the output in two ways: through their own document, or through an admin.

**Route 1a: import a document the team already has.**
1. Ask for setup in the team's public monitoring channel with "@Claude set up oncall", which runs the `oncall-init` skill.
2. When setup reaches a runbook doc or repo carrying standing instructions, such as a CLAUDE.md or a doc laying out the team's investigation process or report formats, it asks whether to import them.
3. Answer yes. From then on every investigation reads that doc first, and its process and format instructions override the skills' defaults, report templates included. Safety rules can never be overridden.

**Route 1b: start from a draft when nothing is written down.**
1. During setup, take up the offer of a starting policy doc. It covers severity levels in the team's own words, how incidents are declared, deploy windows, escalation preference and cadences.
2. Find the draft in the team's own doc store. It is built from a bundled template, and every default is marked "(proposed)".
3. Edit the defaults and accept the doc. The same import step as in route 1a then makes it authoritative.

**Route 2: have an admin ship the instructions.** An admin can use admin-controlled configuration that delivers the plugin and its standing instructions together. Instructions sent this way arrive with the plugin itself, so individual teams have no setup to perform for them.